Finance asks how to split Claude Code spend across projects, a manager wants each engineer's productivity trend for the quarter, and an enablement lead wonders which groups benefit most from the tool. These requests map to cost allocation, productivity analysis and adoption monitoring. All three are common uses of the Claude Code Analytics API, which reports daily metrics per actor (a user or API key) for usage authenticated against a Claude Console organization.